**Organization settings > Claude Tag**, at `claude.ai/admin-settings/claude-tag`, is the admin page for Claude Tag, which runs Claude in Slack workspaces and channels. It controls access, behavior, and restrictions for channels, and most of what it sets applies per workspace and per channel. Changing most of its controls requires the Owner role in the Claude organization. On the Enterprise plan, the **Claude Tag Admin** permission is an alternative to that role.